**Measuring whether Claude delegates to a plugin's subagent**

Trying prompts individually is one way to see whether Claude in Claude Code hands tasks to your subagent, a specialized assistant that Claude picks partly from its `description`. When the subagent is packaged in a plugin, you can instead get scored results across a set of realistic prompts. Every prompt is executed in two conditions, once with the plugin present and once with it absent, and the outcomes are scored. The command that does this is `claude plugin eval`.